A support team lead asks why a refund policy changed. She does not want three separate piles, one per tool, that she must piece together herself. The knowledge-synthesis skill of the enterprise-search plugin, in Anthropic's knowledge-work-plugins repository, names that layout as an anti-pattern, meaning something Claude is told not to do. The skill shows the unwanted form like this, where the `~~` names are the plugin's placeholders for connected sources:

```
From ~~chat: ... From ~~email: ... From ~~cloud storage: ...
```

The matching instruction is "Group by topic, not by source." The skill exists to combine results from multiple sources into a coherent answer, so a chat thread, an email and a document about the same policy change belong together under one topic. The sources still appear as attribution, since the skill also tells Claude to attribute all claims to sources.